**`reason_code` on `auto` permission judgements**

`reason_code` gives the grounds for an `ask` or `deny` judgement under `auto`, the Claude Managed Agents (beta) permission policy in which the server judges each tool invocation individually. It is a string of at most 64 characters drawn from an open registry, so clients must tolerate values outside the current set. That set is "indeterminate" for `ask`, and "high_risk" or "indeterminate" for `deny`. On `ask` judgements the code is meant for client branching and audit rather than end-user display.